`.addTextContent(...)` and `.customToolUseId(...)` are the builder calls that fill in `BetaManagedAgentsUserCustomToolResultEventParams`, the beta event class in the Anthropic Java SDK that returns a custom tool's output to a Claude Managed Agents session. The first holds the output text. The second takes the id of the `agent.custom_tool_use` event being answered.

```java
import com.anthropic.models.beta.sessions.events.BetaManagedAgentsUserCustomToolResultEventParams;

var result = BetaManagedAgentsUserCustomToolResultEventParams.builder()
    .customToolUseId("sevt_abc123")
    .addTextContent("All 42 tests passed.")
    .build();
```

This event is never sent for a call whose `evaluated_permission` is `deny`.